An oversized message and an unattributed message each leave a distinct trace in a Claude Enterprise remote session transcript from the Compliance API. If the content cannot be returned at all, with exceeded size bounds being one example, the message is marked `content_unavailable: true`. If the question is who sent it, an answer exists only for user messages in agent-owned sessions where a sender can be attributed. Every other message, assistant replies included, shows `null`. The field that holds the sender is `sent_by_user_id`.